# How to Create, Change and Archive a Federation Issuer with the Claude API

These steps follow one federation issuer through the Claude API's Federation Issuers endpoints, which are part of workload identity federation (WIF).

**1. Obtain a token.** Every call below needs an OAuth access token with the `org:admin` scope. Either log in with that scope or get the token from a workload identity federation rule. The login command is:

```
ant auth login --scope org:admin
```

**2. Create the issuer.** Send a POST request to the collection path:

```
POST /v1/organizations/federation_issuers
```

**3. List the issuers.** The same path answers a GET request with the list of federation issuers:

```
GET /v1/organizations/federation_issuers
```

**4. Update the issuer.** An update also uses the POST method, but the path now ends in the issuer's identifier. Replace `{federation_issuer_id}` with the ID of the issuer to change:

```
POST /v1/organizations/federation_issuers/{federation_issuer_id}
```

**5. Archive the issuer.** Add `/archive` after the identifier and send one more POST:

```
POST /v1/organizations/federation_issuers/{federation_issuer_id}/archive
```

Steps 2, 4 and 5 all use POST, so the path alone decides the operation: no ID creates, an ID updates, and an ID followed by `/archive` archives. The `org:admin` scope requirement from step 1 applies to each of them, and to the list call in step 3.